**Question:** I run Remote Control on a few projects and can't tell the sessions apart on claude.ai/code. Can I label them?

**Answer:** Give the session a name when you start it. Claude Code 2.1.69 (March 5, 2026) added an optional name argument to both the `/remote-control` slash command and the `claude remote-control` command. The name becomes a custom session title that is visible in claude.ai/code.

As a slash command:

```
/remote-control My Project
```

From the shell:

```
claude remote-control --name "My Project"
```

The argument is optional, so both commands can still be run without a name.